A 429 error while pulling flagged messages on Claude Platform on AWS or Claude Models on Google Cloud (Anthropic managed) is what reads over the rate limit receive. The allowance is 40 reads each minute, and it is counted for the organization. This cap on message reads is part of the Safety Cases API, which is in beta and lets a team's tools read the messages that a Safety Case from Anthropic lists.